A purchasing coordinator at a hunger relief organization suspects that some partner pantries overspend at grocery stores. He'd like a convincing way to show them the difference.

Anthropic's Claude for Nonprofits page quotes a nonprofit that tackled this with Claude. The organization said it used Claude to show one of its partner agencies what it was paying at retail compared with buying through the nonprofit. According to the testimonial, that agency now spends 40% less to feed the same neighbors. The figure is the nonprofit's own report and concerns a single partner agency. The method was a comparison of the two purchasing routes, presented to the agency. The nonprofit also said, "Claude helps us find savings we'd never have spotted on our own," and that Claude is making it a much better steward of every dollar.